**Resuming a Claude Tag session after an authentication failure**

To get a stopped Claude Tag session going again after an authentication failure, the person who made the request waits a few minutes and mentions Claude in that same Slack thread. Work continues from the point where it halted. Should every retry fail the same way, review GitHub repository access for the channel and then move to a new thread. When access looks right and the failure persists, send Anthropic support (support.claude.com) the channel and the time. These steps apply to the message "I hit an authentication error and couldn't finish this turn."